Anthropic's 2026 Agentic Coding Trends Report draws a line between delegation and collaboration. More routine coding tasks can be delegated to AI, the report says, but humans are still reviewing the code. It therefore describes the work as highly collaborative rather than "fully delegated." According to the report, this distinction matters in two places: in how organizations approach AI adoption, and in how they think about the evolving role of engineers.